A recipe writer reads long answers from her Telegram bot and notices that they break in the middle of a sentence, continuing in the next message.

Splitting is necessary because Telegram rejects messages over 4096 characters. The Telegram plugin for Claude Code offers two settings for it. `textChunkLimit` sets the threshold at which a reply is split. `chunkMode` chooses how the split is made: `length` cuts exactly at the limit, while `newline` prefers paragraph boundaries. To get breaks between paragraphs where possible, she runs:

```
/telegram:access set chunkMode newline
```

The threshold is set the same way:

```
/telegram:access set textChunkLimit 4096
```